**A spreadsheet of contacts and a web form**

Back from a trade show, Jorge in sales operations has a spreadsheet of new contacts. His plan is to copy each name, email address, and phone number into the company CRM by hand.

Claude Code with Chrome fits this job because it can both read a local file and operate a web interface. Jorge installs the Claude in Chrome extension (1.0.36 or later), runs `claude --chrome`, and enters:

```text
I have a spreadsheet of customer contacts in contacts.csv. For each row,
go to the CRM at crm.example.com, click "Add Contact", and fill in the
name, email, and phone fields.
```

Claude reads `contacts.csv`, navigates the CRM, and enters the data for each record. It shares Jorge's browser login state, so an existing CRM sign-in carries over. He needs a direct Anthropic plan and `/login`, since API key authentication isn't supported for the Chrome integration.